**Q: The example `code-standards` skill in plugin-dev caps lines at 80 characters and indents everything by 4 spaces, right?**

No, both details differ. The `code-standards` skill belongs to `code-quality`, the sample plugin in the plugin-dev plugin of anthropics/claude-plugins-official, and it sets a maximum line length of 100 characters. Indentation depends on the language: 2 spaces for JavaScript and TypeScript, and 4 spaces for Python.

Two more formatting rules complete the list. Opening braces go on the same line, which the skill labels K&R style. For whitespace, it asks for a space after commas and spaces around operators.